Roughly five weeks separated the beta launch and the end of beta for a Claude Platform citation feature built for retrieval-augmented generation (RAG). Developers had to opt in with the beta header `search-results-2025-06-09` starting July 3, 2025. That requirement was dropped on August 8, 2025, for the Claude API and Vertex AI. The feature that made this transition is search result content blocks.